# Review notes: a draft lab guide to literature searches with Claude Science

A postdoc on a Pro plan drafted tips for searching papers with Claude Science (beta) in Claude. A reviewer corrected four lines.

> "Once the plugins are added, Claude always uses them."

Claude decides when to use the plugins. Tell readers to name the feature if it doesn't: "Use Claude Science to compare these two groups." With the **Claude Science** plugin added, they should ask in a new chat, and pick **Science** under **+** in the message box, if it's there, before the first message.

> "Work in our shared project."

If that project uses the new version of projects (beta), Claude Science doesn't work in shared projects yet. Recommend a private project or a chat outside the project. Add that a failed lookup in the new version of projects, for example one needing a saved API key, calls for a new chat outside the project.

> "If OpenAlex searches fail, the service is down."

Its site, `api.openalex.org`, may be waiting to be allowed. More generally, when Claude can't reach a site that a plugin covers, the reader should add that plugin. On Team and Enterprise plans, an Owner may need to add it first.

> "No settings are involved."

On Pro, Max, and Ultra plans, readers should check three things in **Settings > Capabilities**: that **Use the internet while making files** (in some accounts, **Allow network egress**) is on, that **Allow plugin-listed web requests** is on, and that no new plugin site is waiting. A notice about new resources means there are new sites to allow.